The Messages endpoint of the Claude API, `https://api.anthropic.com/v1/messages`, can be called from curl with the OAuth token of an `ant` CLI login:

```sh
curl https://api.anthropic.com/v1/messages \
  -H "Authorization: Bearer $(ant auth print-credentials --access-token)" \
  -H "anthropic-version: 2026-10-21" \
  -H "content-type: application/json" \
  -d '{"model": "claude-opus-5-6", "max_tokens": 1024, "messages": [{"role": "user", "content": "Hello"}]}'
```

The request carries three headers: the bearer token, the API version and the content type. It includes no OAuth beta header. Should a raw HTTP call of this shape answer 401, try adding `anthropic-beta: oauth-2025-04-20`.